**I'm not assigning any groups on my Claude Enterprise invites, so `write:members` alone should do, right? The role is `managed`.**

No. The `managed` role is enough to require a second scope. For `POST /v1/organizations/invites`, the Enterprise Admin API key always needs `write:members`, and it needs `write:rbac_groups` as well if either of these holds:

1. `role` is `managed`.
2. `rbac_group_ids`, the optional list of groups to assign on acceptance, is non-empty.

Your request meets the first condition, so use a key with both scopes. A key with only `write:members` suits an invite with the `user` role and no groups. As for the second condition, group assignment is gated because joining a group can grant the permissions attached to that group's roles.